Timing explains why a waiting room transfer on the Zoom Video SDK can be lost. If the message telling a customer to move to the main session is sent before that customer has fully joined the waiting session, the customer never gets it. The Zoom plugin's web troubleshooting guide, published in the anthropics/knowledge-work-plugins repository, traces this to a property of the command channel and states the cause this way: "Command channel does not replay history."